The IB Terminology Reference in the ib-check-deck skill (pitch-agent plugin, Anthropic's anthropics/financial-services repository) prefers three template phrasings for strategic rationale in investment banking (IB) materials: "Compelling strategic fit driven by...", "Attractive value creation opportunity through..." and "Synergy potential of $Xm from [specific sources]". Each template leaves a gap for the writer to complete with specifics.